**Q: How do I tell whether our org owner picked a channel's setting for all of Slack or whether nobody configured it at all?**

Read the channel with `include_inherited=true` and check the setting's `type` in `sources`, the field that names where each value comes from in the Claude Tag API (beta, Claude Enterprise organizations only). A type of `slack_default` means the value comes from your organization's Slack defaults, which an organization owner changes in claude.ai, not through the API. A type of `default` means the built-in default applies, such as `{"type": "restrict"}` for `guest_policy` when no level sets it. Neither type has an ID field, so there is nothing further to look up on the object.